A procurement analyst is comparing add-ons for her company's IT team and needs hard numbers for a spreadsheet. For each one, she wants to record how much functionality it makes available to an AI assistant.

For the official Automox MCP server, which connects Claude to an Automox environment and ships as a Claude Desktop Extension, the Claude marketplace listing gives three counts. It exposes 133 MCP tools, spread across 18 domains such as devices, policies and patches. It also exposes 14 MCP resources, among them interactive MCP App UIs for review work like compliance triage. Finally, it offers 6 workflow prompts, including patch_tuesday and triage_failure. Her row for Automox therefore reads 133 tools, 18 domains, 14 resources and 6 prompts.